**Keeping sandbox exceptions in administrators' hands**

Yuki manages developer tooling at a logistics firm. The company runs Claude Code with its sandbox, which restricts the commands Claude runs. She found that developers had been exempting commands from the sandbox whenever one got in their way, and she has been asking teams in a shared document to please stop.

A managed setting does the job. Claude Code 2.1.345, released December 10, 2026, added `sandbox.allowManagedExcludedCommandsOnly`. With it, only admins can exclude commands from the sandbox.

Because it is a managed setting, Yuki places it in the configuration that administrators control for the organization. From then on, a developer who needs a command excluded from the sandbox has to go through an admin. Yuki should make sure that machines run version 2.1.345 or later, which `claude --version` shows, since that is the release that introduced the setting.